Oksana has spent an hour in Claude Code building up context about a database migration. She wants a side task handled by something that knows the whole discussion, without paying to process all of it again from scratch.

A fork suits this better than a regular subagent. It inherits the parent's system prompt, tools, and conversation history exactly. Prompt caching works by matching the start of a request, called the prefix, against recently processed content, and the fork's prefix is the same as the parent's. Its first request therefore reads the parent's cache.

A regular subagent behaves differently. It has its own system prompt and tool set, so its first request doesn't read the parent's cache.